**The probe as the end-to-end re-measure**

In a Claude API preserved-thinking migration, on models such as Claude Fable 5.1, the probe supplies the end-to-end re-measure by replaying test conversations. It waits for a precondition: every attribution line (one history edit, as printed by `prefix_diff.py`) must be gone from the first-break pair, the requests where reasoning first broke. The probe then runs on the same slice of conversations as before. Two results are set against the previous kept state: the share of conversations with a break, and the turn of the first break.